**`ComputerToolUseBlock` (Claude Messages API)**

`ComputerToolUseBlock` is a union of 17 variants in the Claude Messages API. Every variant is named in the pattern of `ComputerKeyToolUseBlock`, with an action between the prefix `Computer` and the suffix `ToolUseBlock`. The 17 action parts are Key, HoldKey, Type, CursorPosition, MouseMove, LeftMouseDown, LeftMouseUp, LeftClick, LeftClickDrag, RightClick, MiddleClick, DoubleClick, TripleClick, Scroll, Wait, Screenshot and Zoom.

```
ComputerToolUseBlock = ComputerKeyToolUseBlock or ComputerHoldKeyToolUseBlock or ComputerTypeToolUseBlock or 14 more
```